**Q: I need numbers before I pitch this change. How much does filtering CPU architectures actually save on an Android APK that includes the Zoom SDK?**

Roughly 26 MB, if you move from both ARM architectures to `abiFilters 'arm64-v8a'`. That is the expected saving given in the SDK Size Optimization guide of the Zoom plugin in Anthropic's knowledge-work-plugins repository. The guide cites these APK sizes from the Zoom Developer Forum:

- No Zoom SDK: about 11 MB
- `arm64-v8a` plus `armeabi-v7a`: about 97 MB
- `arm64-v8a` only: about 71 MB
- `armeabi-v7a` only: about 47 MB

The saving is the gap between the 97 MB and 71 MB builds. Even after filtering, the APK stays far above the 11 MB baseline without Zoom.